A test automation engineer works in an environment where package scripts that run after installation can't execute at all. She installed `@anthropic-ai/claude-code` from npm, but `claude` is still the placeholder script, because the postinstall step that would replace it with the real executable never runs there.

Claude Code's npm package includes a wrapper for this case. It finds the downloaded platform package, which holds the native binary for her system, and launches it:

```bash
node node_modules/@anthropic-ai/claude-code/cli-wrapper.cjs
```

The cost is an extra Node process on each start. If the wrapper prints `Could not find native binary package`, the platform package was never downloaded. She then has to fix disabled optional dependencies first: remove `--omit=optional` (npm), `--no-optional` (pnpm) or `--ignore-optional` (yarn), check that `.npmrc` does not set `optional=false`, and reinstall.